**Q: If hardly anyone uses MCP Roots, Sampling or Logging, why keep them around for another year instead of cutting them now?**

Low adoption is not zero adoption. SEP-2577 (created 2026-04-14) acknowledges that these three Model Context Protocol features see little use, but notes that they are still in use. Removing them immediately would cause unnecessary churn and disruption for three groups: users, the owners of clients and servers, and SDK builders. The proposal therefore uses a deprecation window, a period in which the features are marked deprecated but stay fully functional. That window reduces the impact by giving the ecosystem time to migrate at its own pace.